# Decision guide: which Claude Code telemetry answers which question

Claude Code exports two main kinds of OpenTelemetry data: metrics, which are time series, and events, which describe individual interactions. Pick by the question you have.

**Which skill, plugin, or subagent type is driving spend?** Use the `claude_code.cost.usage` metric and group it by `skill.name`, `plugin.name`, or `agent.name`.

**How is usage trending, and which sessions are heavy?** The same cost metric tracks trends across teams or individuals and picks out high-usage sessions for optimization.

**What do we officially owe?** The cost metric isn't the right tool. It is an approximation, so use official billing data for that figure.

**How do models compare?** Group by the `model` attribute, which is available on `claude_code.token.usage`, `claude_code.cost.usage`, and `claude_code.lines_of_code.count`. For other cuts, all Claude Code metrics can be segmented by the standard attributes.

**Which tools fail or run slowly?** Turn to events. Tool result events support analysis of the most frequently used tools, success rates, average execution times, and error patterns by tool type.

**Where is the performance bottleneck?** Track API request durations together with tool execution times.

**What belongs in an audit record?** Use events again. They are the audit data source for Claude Code activity, and you can send them to a Security Information and Event Management (SIEM) platform.